**No more hand-kept buffers**

In Kwame's note-taking app, a preview pane is redrawn every time more of Claude's reply comes in. He keeps his own string variable and appends each fragment to it, with a second buffer for pieces of JSON.

The Anthropic TypeScript SDK supplies those running values on a `MessageStream`. `.on('text', (textDelta: string, textSnapshot: string) => …)` fires when the API sends a text delta, which is a new fragment of text. `.on('inputJson', (partialJson: string, jsonSnapshot: unknown) => …)` fires when the API sends a JSON delta. In each listener the second parameter is a snapshot, so Kwame redraws from it and drops both buffers. Note that `jsonSnapshot` is typed `unknown`.

```ts
import Anthropic from '@anthropic-ai/sdk';

const anthropic = new Anthropic();

const stream = anthropic.messages.stream({
  model: 'claude-sonnet-5-6',
  max_tokens: 1024,
  messages: [{ role: 'user', content: 'Outline a talk on beekeeping.' }],
});

stream.on('text', (textDelta, textSnapshot) => console.log(textSnapshot));
stream.on('inputJson', (partialJson, jsonSnapshot) => console.log(jsonSnapshot));
```